**We pay for failed attempts too. Counting only successes, which Claude Opus 5.5 coding setup came out cheapest?**

Claude Opus 5.5 alone at `low` effort was cheapest, at $2.92 USD per passed attempt on Anthropic's internal coding benchmark of 134 repository tasks on Claude Managed Agents. The subagent setups used Claude Opus 5.5 as orchestrator with Claude Haiku 5.5 subagents, all at `medium`:

| Configuration | Cost per passed attempt |
| --- | --- |
| Opus 5.5 alone, `low` | $2.92 USD |
| Subagents, 113-word delegation prompt | $4.81 USD |
| Subagents, no added prompt | $4.86 USD |
| Opus 5.5 alone, `medium` | $6.63 USD |

The `low` setup also had the lowest pass rate, 63.0% against 72.1% at `medium`. Costs are list-price token costs with 5-minute prompt caching, excluding session runtime.